**Do I still need an iteration limit if my Go handlers can deny calls?**

*So I added approval checks to all my risky tools in the Go tool runner, and I'm feeling pretty good about it. Can I drop the iteration cap now that dangerous calls get refused?*

Leave `MaxIterations` set. It bounds the automatic tool-use loop in `BetaToolRunner`, the beta runner in the Claude API Go SDK, and an approval check solves a different problem.

An approval gate is a check inside a tool's handler that returns an error before the work starts. It controls whether one particular call does its work. The refusal goes back to Claude as a `tool_result` with `is_error: true`. The limit on the loop as a whole comes from `MaxIterations`, so use the two together: gates in the handlers and a bound on the runner.